Can automated support handle tricky money questions without annoying customers? Tomasz, head of customer service at a digital bank, keeps hearing that question from his director, because his small team struggles with complicated cases and specialists are hard to recruit.

A data point he can bring comes from Anthropic's article "Building AI agents for startups," published November 3, 2025. It describes Gradient Labs as an AI-powered customer support platform for financial institutions. According to Anthropic, Gradient Labs maintained 80-90% resolution rates in complex financial support, with 98% customer satisfaction. The two figures address both halves of the director's question: how many cases got resolved and how customers felt about it. The article offers Gradient Labs as an example of AI agents providing expertise that startups find difficult to hire.